**What's the difference between `capability_access_all` and `capability_access_all_ga` on a Claude Enterprise custom role, and how should my audit script count them?**

Both are blanket grants: `action` values on an `organization` permission that the Admin API lists as a single row and never expands into individual features. `capability_access_all` covers every product feature. `capability_access_all_ga` covers every stable product feature, meaning each one not labeled beta or research preview.

Your script should count such a row as covering everything its variant describes, not only the features that other rows name. Three things stay outside either grant:

- model access
- the admin-panel permissions prefixed with `permission_`
- `inference_hooks_inspection`, which a role holds only through a row that names it